**Bug report from our own team:** the nightly job that gathers a Claude Managed Agents session's output keeps picking up old uploads from unrelated projects. It calls `client.beta.files.list` with no filter. I assumed the list defaulted to the current session?

It has no such default. Without the `scope_id` filter, the Files API list returns all files uploaded to your account, which explains the unrelated uploads. To see what one session produced, add `scope_id` for that session. The results are then limited to the files that the session wrote to `/mnt/session/outputs/`.

The corrected TypeScript SDK call:

```ts
await client.beta.files.list({
  scope_id,
  betas: ["managed-agents-2026-04-01"],
});
```

Over raw HTTP, the same filter is a query parameter: `GET /v1/files?scope_id=...`.